A warehouse software team wants an agent to query an inventory service that has only an internal address. Nothing on the public internet can route to it. This is one of three needs that a self-hosted sandbox in Claude Managed Agents (beta) fits. In that setup, a program you run, the worker, executes the agent's bash and file tool calls on your machines.

- **Internal services that aren't publicly routable:** bash, file, and worker-served custom tools run inside your network. This is the warehouse team's case.
- **Data that can't leave your network:** files and processes stay on your worker, although what a tool returns to the model still reaches the Managed Agents service.
- **Your organization's own compliance and audit controls:** tools run on hosts that you configure, log, and audit.